The Revolut X plugin for Claude lets users backtest trading strategies on Revolut X through natural language. Its tool list in the Claude marketplace includes `grid_backtest` and `grid_optimize`, the two tools whose names begin with `grid_`. Revolut LTD. makes the plugin, which also covers balances, orders and market analysis.